Priya, a backend developer, asks Claude in a Slack thread to refactor a billing module. A while later, instead of a result, she sees a note that begins "I got disconnected partway through and may not have finished".

That note is the disconnect message in Claude Tag, the product that lets people work with Claude by mentioning `@Claude` in Slack. Its other form begins "I lost my connection". Either one means that the machine running the thread's session, the sandbox Claude works in, stopped partway through a turn. The step Claude was on may not have finished, so Priya shouldn't assume the refactor is complete. The rest of the message tells her what comes next: either Claude is recovering on its own and she should wait a stated time before mentioning it, or she should mention it so that it can start again.